Sometimes Claude Code reports that a Model Context Protocol (MCP) server failed and offers no HTTP status, error code or error text to explain it. The cause then has to be found outside Claude Code: `curl -I` against the server's URL when it's a hosted HTTP server, or the configured command run straight in your terminal when it's a local stdio process. The status that always calls for this is `Connection error`. Updating won't add an explanation, because no Claude Code version appends detail to that status.